**Q: So I've got a chat app on the Claude Agent SDK and the replies stream in nicely. I assumed that once the agent starts, all I can do is watch until it finishes. Is a stop button even possible? And could users add a screenshot?**

Both are possible. The Claude Agent SDK supports sending messages to a running agent, and that capability lets your application interrupt Claude's response or attach an image to a message. It is a separate topic from streaming output, where the `include_partial_messages` (Python) or `includePartialMessages` (TypeScript) option gives you incremental updates on what Claude is generating.